When a link should land someone in a Claude Code editor tab inside VS Code, a `claude-cli://` deep link is the wrong choice, since that scheme opens a terminal window. The Claude Code extension for VS Code has a handler of its own for this purpose, and its address is `vscode://anthropic.claude-code/open`.